A recruiter may want to know who has left a particular company and where they went, who has joined it, or who counts among the alumni of a given company or school. The same recruiter may need candidates matched on location, education, work history, skills and title. These recruiting and candidate sourcing searches are offered in Claude by Crustdata: B2B Contacts, Prospecting & Recruiting, a plugin in the Claude marketplace.